**Q: My MCP server needs something from the client partway through a call. I was going to write a JSON-RPC request to stdout and wait for the answer. Does that work?**

A: That is prohibited in specification version 2026-07-28 of the Model Context Protocol (MCP). On the stdio transport, the server MUST NOT write JSON-RPC requests to `stdout`. Server-to-client interactions are carried in `InputRequiredResult` replies instead, which belong to the pattern called Multi Round-Trip Requests. Your plan would also stall on the other side, because a stdio client MUST NOT write JSON-RPC responses to the server's `stdin`. Have the server reply with an `InputRequiredResult` when it needs to interact with the client.